Tomasz owns a walking-tour business in a port city. Some guests tell him they planned their trip with a search engine, and others say they asked an AI assistant. His tours rarely seem to appear in either place, and he asks whether one tool can work on both. The Claude marketplace listing for Ploy, an AI marketing platform, says it can: among its stated capabilities is improving a website's visibility in search engines and in AI answers. The claim is Ploy's own, and it names both channels together, so it covers the two routes by which Tomasz's guests find tours. To try it, he would add the Ploy plugin to Claude, connect a Ploy account, and start the work as a task in the conversation.